Priya maintains an MCP server for a hotel chain's room search. She tested it once with 20 calls in flight and it looked fine, but that told her nothing about the point where it starts to struggle. Her plan was to rerun the test five times with bigger numbers and paste the results into a spreadsheet.

The MCP Inspector's stepped and ramped load testing does this in a single run. One concurrency or rate shows how a server behaves at only one load level. A stepped or ramped run executes consecutive stages at rising levels and gives one summary row per stage, so she can see where latency or errors begin climbing. In the CLI she adds `--load-steps` or `--load-ramp` to a `--method tools/call --load` run. In the web client's **Load test** panel, she enters comma-separated **Steps**, by concurrency or by rate.